Cloudflare, a plugin in the Claude marketplace on claude.com, provides Skills for the Cloudflare developer platform. Its listing names six areas that these Skills cover: Workers, Durable Objects, the Agents SDK, MCP servers, the Wrangler CLI and web performance. The Skills are platform guidance, and the plugin offers them alongside the Cloudflare MCP server.